A trainer at a logistics group prepares Claude lessons for several subsidiaries. Some staff seem to have Cowork as its own product and others see it merged with chat, and she has been collecting screenshots to work out who has what.

An administrator can read this from the Compliance API by calling `GET /v1/compliance/organizations/{organization_id}/settings` with each subsidiary's UUID. Each organization must belong to the API key's organization hierarchy, or the call returns 404.

`cowork_enabled` reports whether members can use Cowork as a separate product. Its admin setting is "Enable for your organization", for Cowork. The merged experience, unified Chat and Cowork, is reported by a different Boolean, `chat_cowork_unified_enabled`, so `cowork_enabled` alone does not tell the trainer which lesson to give. A third value, `efficient_mode_enabled`, reports whether efficient mode is on for unified Chat and Cowork.